When Workday adds an agent, an organization's admins have a route for offering it to people in Claude: the connector they already have. Making the added agent available is an admin action, and it runs through that existing connection. The connector in question is Sana from Workday, a plugin listed in the Claude marketplace that brings Workday agents, data and actions into Claude.